# Design note: why all Claude for M365 add-ins share one store on a device

**The behavior.** Over time a user may run several Claude for M365 add-ins: the per-app store listings, an enterprise sideload, or a custom manifest that points the add-in at the organization's own cloud. On a given device they all read and write the same store, because every one of them is served from `https://pivot.claude.ai` and browser storage is keyed to that address.

**The mechanism.** A manifest is the file that describes an add-in to Office. Loading takes three steps:

1. Office reads the manifest.
2. It finds the `<SourceLocation>` URL.
3. It opens that URL in an embedded browser.

The embedded browser then follows the ordinary web rule and assigns storage by the page's address, which consists of scheme, host, and port. The add-in's ID, version, and display name play no part in the lookup. A manifest therefore resembles a bookmark more than a container: deleting a bookmark does not delete the site's cookies.

**What lies outside the address.** A query string is not part of it. Each third-party manifest is built for one organization and carries that organization's configuration in a query string, so no two are alike. All of them still land in the store that every other install uses.

**What lies inside the address.** Any change to the three components gives the add-in a new, empty store:

| Component | Change that starts an empty store |
| - | - |
| Scheme | Serving over `http` instead of `https` |
| Host | Serving from a different host |
| Port | Serving from a different port |

The earlier store is not deleted in these cases. It remains on the device, but nothing reads it.